Priya sells ceramics online and already lets Claude update product listings and look after orders in her Shopify store. When she needs packing supplies, she assumes the same link can pay for them too.

It's a different connection. The Shopify connector lets Claude work in her Shopify store, for example to manage products and orders. Paying for purchases is the job of Shop Pay, Shopify's wallet, which is available only in Claude Duet, a research preview for Pro and Max plans in the US.

The two are connected separately, so Priya adds Shop Pay inside Claude Duet: avatar, the option to connect payments, Shop Pay, then sign in and approve access. Neither depends on the other. She could keep only the Shopify connector, and someone who doesn't use that connector could still pay with Shop Pay.